Trying out a prompt in a workspace protected by the organization's own key leaves no saved copy of that prompt or its response in the browser. The same workspace offers neither **Share** nor **History**, since both are turned off. These are the effects of customer-managed encryption keys (CMEK) on the Playground in the Claude Console on Claude Platform.